**AI Fluency for Scientists (beta): course overview**

AI Fluency for Scientists (beta) is a course on Claude Academy. It is a structured program that teaches scientists how to approach their work in an AI-fluent way. The course consists of 40 lessons and takes about 3 hours in total. Finishing it does not earn a completion badge, and the course is labeled beta.